Suppose a Model Context Protocol (MCP) server sits on an internal network and accepts no inbound connections from outside it, yet a Claude Managed Agents agent (beta) needs its tools. The MCP connector dials in from Anthropic's side, so it would need a reachable HTTP endpoint or an MCP tunnel. The alternative keeps the server closed to the outside: the worker in your self-hosted sandbox connects to it as the MCP client, and the agent gets the server's tools declared as custom tools, meaning tools run by your code.